Some developers want cheaper repeated context on the Claude API without deciding for themselves which block of the request to cache. The API can make that choice and will cache the request's last cacheable block. This behavior is called automatic caching, the simplest kind of prompt caching, and a TypeScript SDK request gets it when `cache_control` is a top-level field of `client.messages.create`.

```typescript
const response = await client.messages.create({
  model: "claude-opus-5-6",
  max_tokens: 16000,
  cache_control: { type: "ephemeral" },
  system: largeDocumentText,
  messages: [{ role: "user", content: "What are the open questions?" }],
});
```